`downloadable` is `false` on every file that a developer uploads to the Claude Files API, as the upload response shows with `"downloadable": false`. Downloading is limited to files that were created by skills or by the code execution tool. A PDF or dataset sent up by the application therefore can't be downloaded through the Files API.